Limiting what users and systems can access is the job of least privilege, but agentic applications call for a principle that reaches further. For each tool an agent uses, three things get restricted: the actions it can perform, how frequently it can perform them, and where. As Anthropic's Zero Trust for AI agents guide reports, OWASP coined the name for this extension of least privilege, calling it least agency.